# How to connect a github.com repository with `/install-github-app`

This procedure is the quick setup for the Claude Code GitHub Action (`claude-code-action`), which runs Claude Code inside your repository's workflows and is configured through workflow files there. Once it is on, it can turn issues into pull requests, fix bugs from a comment, or automate recurring tasks. You need admin access to the repository.

1. Install the GitHub CLI, sign in if you haven't, and start Claude Code in the repository:

   ```bash
   gh auth login
   claude
   ```

2. Enter `/install-github-app` at the Claude Code prompt. Should setup report missing GitHub CLI permissions, run the command it prints and begin again.
3. The Claude GitHub App page (github.com/apps/claude) opens in your browser. Install the app and give it access to the repository; installing grants the app several permissions. Go back to Claude Code and press Enter.
4. Pick **Set up GitHub Actions workflows**. In a repository with no `claude.yml` yet, the list holds an `@claude` mentions workflow and a pull request review workflow. Deselect one if you don't want both.
5. Choose a credential: create a long-lived token with your Claude subscription, or paste an API key. The question doesn't appear when Claude Code already has an API key, because that key is used. By default the repository secret is named `CLAUDE_CODE_OAUTH_TOKEN` for a subscription token and `ANTHROPIC_API_KEY` for an API key.
6. Read the planned changes and select **Yes, make these changes**.
7. Claude Code pushes a branch whose workflow files already use your secret, then opens GitHub with a pull request ready to create. Create it and merge it, which turns the workflows on.

Test mentions by tagging `@claude` in an issue comment.